A student opened `agents/webhook-demo.md` in the self-hosted sandboxes example of anthropics/claude-quickstarts and saw a block of settings between two `---` lines, followed by a paragraph of plain English. He asked how one Markdown file becomes a working agent.

The command `ant apply` splits the file in two. The frontmatter, meaning the block between the `---` lines with fields such as `name`, `model` and `tools`, is sent as the agent's configuration. The text below the frontmatter is sent as the system prompt. Afterwards, `ant apply` records the agent's ID and version in `claude-lock.json`.

From the `webhook-demo` directory, with the `ant` CLI 2.0 or later, he runs:

```sh
ant apply .
```

It shows the plan and, once he approves, creates the agent and its self-hosted environment.